On her first week as a marketing assistant at a language school, Amara inherits the school's Facebook and Instagram advertising. The plugin for it is already in Claude, but she does not know what it can run or how to pick the right account.

That plugin, Meta Ads by Markifact, includes a component named getting-started for this stage. Its description in the Claude marketplace says to use it "for onboarding or guidance on the plugin's workflow." It teaches three things about the Markifact plugin: how to discover and run marketing operations, how to select connections and accounts, and how to work with files. Amara's two questions fall under the first and second of these. The advertising work itself, such as reports and account audits, belongs to a separate component named meta-ads.